**Q: We already have committed spend with Anthropic. How do we put it toward a partner's product?**

Reach out to your Anthropic account team; that conversation is how you get started. The route is the Claude Marketplace, which features Claude-powered tools for enterprise customers. An organization with an existing Anthropic spend commitment can apply some of it toward Claude-powered partner solutions there. Two conditions are worth keeping in mind. The option depends on the commitment already being in place, and it covers a portion of that commitment rather than all of it. Anthropic's stated goal is to simplify procurement and consolidate AI spend for the buying organization.